**We disabled the encryption key on a Claude workspace nobody's using this week, and no webhook came. Is delivery broken?**

Idle keys can explain it. Anthropic sees a refusal from your key management service only when a request uses the key. With no requests, `external_key.failed` might not be sent by organization webhooks (beta) at all.

Low traffic affects the recovery event as well. If no request uses the customer-managed encryption key within about a day of the last refusal, Anthropic stops waiting for a success, and `external_key.recovered` might not arrive. For a quiet workspace, validate the key through the Admin API and send a Messages API request there instead of counting on either event.